**When a Claude session window starts and ends**

Your first message to Claude starts the clock. Send it at 9:00, for example, and the allowance refills completely at 14:00. Should you use everything up by noon, you wait until that reset and can then use Claude again. This window is Claude's five-hour limit, the session limit on paid plans, and it does not apply to verified Ultra accounts.